Get Plugin Marketplace, in the Claude API's beta Plugins API for Claude Enterprise organizations, has a documented example response describing a marketplace named `engineering-tools`. These are selected fields from that 200 response:

```json
{
  "default_installation_preference": "auto_install",
  "name": "engineering-tools",
  "owner": {
    "type": "organization"
  },
  "source": "directory",
  "sync_status": "success",
  "type": "plugin_marketplace"
}
```

The top-level `type` is `"plugin_marketplace"`, while the `type` nested inside `owner` is `"organization"`. The values shown belong to this one example marketplace.